Half an hour of work can be left without a resumption token when a request outlasts what the platform allows. On Claude Models on Google Cloud (Anthropic managed), that can happen after 30 minutes. With Resumable Messages (beta) enabled, a request that reaches its server timeout ends in a 200 response with `stop_reason: "server_timeout"`, and it can be resumed if it carries a token. Making that pause arrive first takes an integer between 15 and 29 in a top-level field, as in this body fragment for `server_timeout_minutes`:

```json
{
  "server_timeout_minutes": 20
}
```